A build engineer runs long Claude Code jobs and sometimes sees requests come back because the service is too busy. Claude Code tries again, but he would like it to wait longer before doing so.

The busy response is an overloaded request, status 529, and the waiting between retries is called backoff. Claude Code 2.1.292 added an environment variable for this case:

```
CLAUDE_CODE_OVERLOADED_RETRY_BASE_DELAY_MS
```

It sets a longer base delay for the backoff when retrying an overloaded (529) request. The base delay is the value that the backoff builds on, and the variable exists to lengthen it. He sets it in the environment where Claude Code runs, on version 2.1.292, which introduced it. Its described scope is the 529 overloaded case specifically.